Checking whether a plan for a Timebase Atlas domain or library would conflict with existing content, or duplicate it, can happen before any change is made. A check after a change is also possible. Both are among the three uses that the Claude marketplace listing gives for reviewer, the Timebase Atlas plugin component that reports what it finds and alters nothing.